Experimental is the first stage of a Model Context Protocol (MCP) extension under SEP-3392 (Final, created 2026-09-25). The specification lives at `specification/experimental/<name>` inside an `ext-<area>` repository, or in a separate `experimental-ext-<name>` repository. Any change is allowed at any time and without notice, and it needs only approval from an Extension Maintainer, a maintainer listed in the repository's `MAINTAINERS.md`. Implementers get no promise at this stage, since the design may change or disappear. The current MCP specification is authoritative for later changes to these rules.